**I'm writing a parser before I have credentials. What shape comes back when I list Claude Tag's Slack workspaces?**

The response of the Claude API's beta endpoint `GET /v1/organizations/claude_tag/slack_workspaces` has two top-level members. `data` is an array of `BetaClaudeTagSlackWorkspace` objects, newest first, and `next_page` is a cursor string, or null on the last page. Each object in `data` has these fields:

- `type`, which is always `"slack_workspace"`
- `id`, the workspace's identifier
- `created_at` and `updated_at`, both date-time strings
- `settings`, what the workspace stores or, with `include_inherited`, what applies in it
- `slack`, which holds Slack's own identifier as `workspace_id`
- `sources`, the settings level that each value in `settings` comes from